Picking only the most likely predictions keeps a language model away from uncommon vocabulary and unexpected sequences of words. Someone who wants the model to explore those rarer options can adjust how much randomness enters its predictions during text generation. The parameter that controls this randomness is temperature, a term that applies to language models in general and not only to Claude.